GitHub's remote MCP server can be added to Claude as a custom connector, and the settings depend on the URL. With the base URL `https://api.githubcopilot.com/mcp/`, you register no OAuth client, since people sign in to GitHub through a client that Anthropic has already registered with GitHub. A toolset URL such as `https://api.githubcopilot.com/mcp/x/issues`, or a GitHub MCP server URL ending in `/readonly`, is different. Those require a GitHub App that you register yourself and enter with both its client ID and its client secret.